**The "don't retry" instruction in MCP error messages**

A do-not-retry instruction belongs in an MCP tool's error message whenever the failed call might have changed data. MCP (Model Context Protocol) servers send these messages to Claude, which can't inspect the tool's code and so can't tell from the code whether a failed call left a change behind. The condition is possibility, not certainty: if data might have changed, the message should tell Claude not to retry. As with any MCP tool error message, it should also say what went wrong.